`platform`, `aws_region`, `aws_account_id` and `workspace_id` form the complete required set for an Anthropic Terraform provider block that targets Claude Platform on AWS. None of the four is optional there. `platform` is `"aws"`, `aws_region` is the AWS region of the workspace, `aws_account_id` is the account that the AWS credentials must belong to, and `workspace_id` holds the ID of the workspace.

```hcl
provider "anthropic" {
  platform       = "aws"
  aws_region     = "us-west-2"
  aws_account_id = "123456789012"
  workspace_id   = "wrkspc_01AbCdEf23GhIj"
}
```